# Troubleshooting: web searches in a Claude Code terminal session do nothing

**Symptom.** In a long interactive terminal session, WebSearch calls show up in the conversation as calls that did nothing, and Claude's answer may say that it relies on information gathered earlier.

**Cause.** The session has reached its search limit, which is 200 WebSearch calls. Subagents, the helpers that Claude starts with their own context window, draw on the same 200 as the main conversation. At the limit, Claude Code tells Claude to carry on with what it has already gathered and to say so in its answer.

**Fix 1: raise the cap.** Set `CLAUDE_CODE_MAX_WEB_SEARCHES_PER_SESSION` to a positive whole number. No setting turns the cap off.

```bash
export CLAUDE_CODE_MAX_WEB_SEARCHES_PER_SESSION=500
```

**Fix 2: wait.** On Claude Code v2.1.290 or later, the limit of an interactive terminal session refills at about 100 calls per hour. `CLAUDE_CODE_WEB_SEARCH_REFILLS_PER_HOUR` changes that rate and takes a number of calls per hour:

```bash
export CLAUDE_CODE_WEB_SEARCH_REFILLS_PER_HOUR=50
```

**Fix 3: start a new conversation.** Running `/clear` at the Claude Code prompt resets the count.

**If `/clear` didn't help.** The count carries over when work that can still spawn subagents survives the clear. A running workflow is one such case. Raise the cap or wait for the refill instead.